Stored versions of an organization's Claude Code settings documents are capped, and the organization cannot bring the count down on its own: neither claude.ai nor any API call reduces it. Contacting support is the way forward. This cap is the settings history limit, and the beta Claude Code Managed Settings API signals that it has been reached with an HTTP 400 error coded `settings_history_limit_exceeded`.